**Q: Why bother adding prompts to my MCP server? My users can already type "convert report.pdf to markdown" and Claude handles it.**

That one-line request does work fine, and nobody needs a server prompt to get the task done at all. The gain is in quality and consistency. An MCP server prompt is a ready-made set of instructions that the server's authors have carefully developed and tested, and users who rely on it get more consistent, higher-quality results than they do with ad hoc wording. For the Markdown conversion, a thoroughly tested prompt can include specific instructions about formatting, structure and output requirements, and it would probably produce a much better document than the short request does.